# Decision guide: what to send for each waiting tool call in Claude Managed Agents

When a Claude Managed Agents session pauses at `requires_action`, the application works through the waiting event IDs. `run_gate_loop`, the loop in the Claude Cookbook's MongoDB Atlas fraud-review example (Python SDK), keeps two structures for this: `pending`, a dict of the `agent.custom_tool_use` events seen so far, and `responded`, a set of the IDs it has already answered. For each ID it asks these questions in order.

| Question | If yes |
|---|---|
| Is the ID in `responded`? | Skip it; it already has its one result. |
| Is the ID absent from `pending`? | Skip it; there is no stored call to run. |
| Is the tool `escalate`? | Send `{"human_decision": ...}` from the human resolver. |
| Does a handler match the tool name? | Run it on `call.input` and send what it returns. |
| Does no handler match? | Send `{"error": f"unknown tool {call.name}"}`. |

The first two rows and the last row treat their cases differently. An ID that was answered before, or never stored, gets no reply. A stored call with an unfamiliar name still gets one, because an unanswered call leaves the session paused.

Whichever row produces the result, delivery is identical. The loop adds the ID to `responded` and posts a `user.custom_tool_result` event whose `custom_tool_use_id` is the tool-use event's `id`:

```python
responded.add(event_id)
client.beta.sessions.events.send(
    session_id=session.id,
    events=[
        {
            "type": "user.custom_tool_result",
            "custom_tool_use_id": event_id,
            "content": [{"type": "text", "text": json.dumps(result)}],
        }
    ],
)
```

After the result is posted, the session resumes.